An AI policy can be out of step with practice in two different ways: it can say something that no longer reflects what the company does, or it can say nothing at all about a practice. The first kind of gap is labeled REQUIRED and the second ADVISABLE. These two labels are the gap classes used by policy-monitor, the skill in the ai-governance-legal plugin of Anthropic's claude-for-legal GitHub repository that checks for policy drift.